Read each tunnel's banner while responding to a Tunnels API key that may have leaked in Claude Enterprise, because one wording leads to an action you can't undo. A research preview MCP tunnel showing "This is a beta tunnel" goes through the beta tunnel steps, and those steps archive it permanently. The work isn't finished at that point: checking each tunnel is the step that follows in the response to the exposed key.